**Azure Identity client library as the source of the Entra token**

The Azure Identity client library can perform the Microsoft Entra exchange for an Azure Kubernetes Service (AKS) workload that already uses it. Its `DefaultAzureCredential`, given the scope `api://<APP_ID>/.default` (the Claude API audience registration's client ID), returns the Entra token. The library reads `AZURE_FEDERATED_TOKEN_FILE`, `AZURE_CLIENT_ID` and `AZURE_TENANT_ID`, the same variables a manual request would use. Supply the token to the Anthropic SDK through `identity_token_provider`, which is the option's name in Python.